**My TypeScript deploy script creates a Claude Managed Agents agent and immediately starts a session. How do I guarantee the session uses that exact version?**

Pass the pinned object form of `agent`, using the `id` and `version` from the object that `client.beta.agents.create()` returned:

```ts
const session = await client.beta.sessions.create({
  agent: { type: "agent", id: agent.id, version: agent.version },
  environment_id: environmentId,
  async_tools: { type: "enabled" },
  title: "Hello World Session",
});
```

Writing `agent: agent.id` instead would be the string shorthand, which selects the latest version. In this example, `environment_id` is the other required field and `title` is an optional human-readable name. `async_tools` is optional and create-only; it lets the agent keep working and read messages while tool calls run, and it changes how your client answers calls.